An engineer at a customer-survey analytics firm searches the Claude Console for the place to say where customer-token requests should run, and finds no such field. He also isn't sure which workspace would qualify.

For a Linked billing app (beta; customers pay for Claude API usage through their own Claude organization), this is the default workspace. The field shows up only after an operator service account, the non-human account that bills customers, has been saved. After that:

1. On the **Client authentication** tab, under the operator service account, find **Default workspace for platform auth mode OAuth tokens** and click **Choose workspace**.
2. Pick a workspace that isn't archived and that includes the service account as a member, then click **Save**.

The built-in workspace named **Default** is always an option, since every service account belongs to it.